Cataloguers at an auction house draft lot descriptions with Claude, and bidders ask a Claude-powered helper about upcoming sales. Both features were built years apart in the same Claude Console organization. Staff traffic is far larger, so the developer leans toward declaring the whole thing in-house.

For Enterprise Frontier Safeguards (EFS), in beta on Claude Platform, an organization with both uses gets the **Customer use** answer in the Verification Portal (portal.anthropic.com). The cataloguers' traffic then moves to a separate **Internal use** organization, the type for traffic from the company's own team only.

The portal can create that second organization or link one the auction house already has. In both cases it links the two organizations, and the link can't be undone. The developer should also know that switching to **Customer use** ends access that is only for internal use, can block some requests, and can't be reversed without Anthropic support.